A controller suspects that a token was mispriced sometime during a volatile week and wants to see hourly prices from Monday through Friday. He expects to set a five-day range and download one file.

The TRES Finance report for this is Asset Fiat Values (`DAILY_ASSET_PRICING`), which gives hourly asset pricing for a day. According to the tres-report-advisor skill in the TRES Finance plugin for Claude Code, each export spans one 24-hour period only. Pricing across several days therefore takes several exports, so the controller generates five of them, one per day, and lines them up. While reading them he can check the Price Source column, where the value "manual" means that someone overrode the price.